The `infringement-triage` skill, in the ip-legal plugin of Anthropic's claude-for-legal repository, separates two kinds of trademark dilution for Claude to consider. Blurring is harm to a mark's distinctiveness, and tarnishment is harm to its reputation. The skill also lists four defenses to a dilution claim: comparative advertising, news reporting, fair use and non-commercial use.